**Side by side: workspace and channel objects in the Claude Tag API**

The Claude Tag API, in beta and restricted to Claude Enterprise organizations, configures Claude Tag (Claude as a Slack teammate) through workspace objects and channel objects. Both have the same seven top-level fields: `type`, `id`, `slack`, `settings`, `sources`, `created_at`, and `updated_at`. The table compares an example of each.

| Field | Workspace | Channel |
|---|---|---|
| `type` | `slack_workspace` | `slack_channel` |
| `id` | `slws_011CZkZnWa7xPc3uJfZe5LgT` | `slch_011CZkZmRt4vNq8sHbYw2KdX` |
| `slack` | `workspace_id`: `T01ABCD2EFG` | `workspace_id`: `T01ABCD2EFG`, `channel_id`: `C05HJKL6MNP` |

The top-level `id` is the API's identifier, and the values nested in `slack` are Slack's. Slack's pair is what channel setup accepts. The API's `id` is what a change to the channel's settings accepts.

Inside `settings` and `sources`, six keys repeat: `enabled`, `instructions`, `model`, `environment_id`, `guest_policy`, and `reply_mode`. The `sources` field identifies the level behind each stored value. Instructions that a workspace stores show up on the workspace object as:

```json
"instructions": [
  {"type": "slack_workspace", "slack_workspace_id": "slws_011CZkZnWa7xPc3uJfZe5LgT"}
]
```

Instructions that a channel stores show up on the channel object as:

```json
"instructions": [
  {"type": "slack_channel", "slack_channel_id": "slch_011CZkZmRt4vNq8sHbYw2KdX"}
]
```

Both entries are lists, and both point to the API's `id`.

A channel's `settings` contains what that channel stores and omits whatever it inherits, so it doesn't describe the full configuration in effect. When `enabled` is `null`, the channel inherits whether Claude is on. Reading what applies in the channel gives the actual answer.